A team that calls the Claude API directly, with its own HTTP code, may see long requests cut off because a network dropped an idle connection. One mitigation works at the socket level: setting a TCP socket keep-alive. It can lessen the effect of such timeouts on some networks, so the benefit depends on the network in use. Applications built on the Anthropic SDK already have this, because the SDK sets a TCP keep-alive socket option.